A project or business name, together with a description of what that project or business is, forms the required input for one AI website builder in the Claude marketplace. Goals and structure are examples of what the description can include. The extension that asks the user for these two items is B12 Website Generator, which is powered by B12.